**Feature removal after MCP hard freeze**

Feature removal is the fallback in SEP-3398, a Model Context Protocol (MCP) process proposal accepted 2026-10-14, for a defect that cannot be corrected safely in time after hard freeze (1 month before release). The affected new feature and the changes that depend on it can be taken out, but doing so is not automatic. It also requires a qualifying emergency and approval through the same full Core Maintainer vote that a correction would need. The rest of the specification proceeds on schedule.